An alert designed to fire when a scheduled task's sessions are deleted has no event to trigger on in the log a Claude Enterprise team might poll. A user deletes the task, the sessions from its runs are deleted with it, and neither step is recorded in the Compliance API's Activity Feed. The sessions are unrecoverable through the API at that point, so transcripts that must be kept need to be exported on a regular schedule beforehand.